**Where the environment worker's credential appears**

An environment worker in a Claude API self-hosted environment executes a work item with the help of a credential payload. Polling for work is the only retrieval path on which that payload may be present, and any other way of retrieving the work item yields null in its place. Code that reads the item outside of polling should therefore expect no credential. The payload's location is the `secret` field of the beta `BetaSelfHostedWork` object.